Every Friday, a developer at a farm-equipment rental startup screenshots the Claude security checklist and compares it by eye with last week's picture. The goal is a proper timeline of sign-offs.

The Activity Feed in the Compliance API supplies it for Claude Enterprise organizations. For the Security posture page in claude.ai, the feed answers what changed, when, and who changed it. It records an activity, also called an event, when someone attests to a control (records how the organization stands on a recommended setting), changes an attestation, or clears one. Reading these takes the `read:compliance_activities` or `read:org_audit` scope.

Automatic endings are different. An attestation can lapse without anyone acting, for example when its `review_date` arrives, and the feed records that only sometimes. Silence in the timeline therefore does not prove that an attestation still holds, so check stored events against the Security posture results endpoint.